Marta runs marketing for a regional furniture retailer and already uses Semrush. She wants help organising her search work with Claude, which ranges from finding keywords to checking what competitors do and preparing reports.

The Claude marketplace lists a plugin for this, Semrush Skills - Automations.app, at claude.com/marketplace/plugins/semrush-skills-automations-app. Its stated purpose is to plan Semrush SEO workflows, where SEO means search engine optimization. The listing names eight areas: keyword research, competitor analysis, technical audits, rank tracking, backlinks, content optimization, reporting, and API cost review.

Marta's tasks of keyword research, competitor analysis and reporting all appear among those areas. The listing describes the plugin's work as planning these workflows. To get it, she opens the marketplace page and uses the "Add to Claude" link, which opens in a new tab.